# Decision guide: MCP servers in a Claude Messages API request

A request to the beta Messages API can name MCP servers in `mcp_servers`. Use the questions below to decide what to do when such a request fails or streams something unexpected.

**Was the request rejected with HTTP 403 and `organization_mcp_servers_disabled`?** An admin of the organization turned off MCP servers in the Console. The request cannot use `mcp_servers` under that setting.

**Was it rejected with HTTP 400 and `mcp_server_name_invalid`?** The model does not accept one of the server names. The name may appear in `mcp_servers` or in an `mcp_tool_use` block, so rename the server in every place the request mentions it, then retry.

**Did the stream open a block the client does not handle?** A `content_block_start` event can announce any of 18 block kinds. Three are specific to MCP: MCP tool use, MCP tool result and MCP tool listing. The remaining fifteen are text, thinking, redacted thinking, tool use, server tool use, web search result, web fetch result, advisor tool result, code execution result, bash code execution result, text editor code execution result, tool search result, container upload, compaction and fallback.

**Did an `mcp_tool_use` block end with `incomplete: true` on its `content_block_stop` event?** The block is absent from `content`, because the response stopped or a fallback model took over first. Leave its input unparsed. The same rule covers `server_tool_use` and `tool_use` blocks, and an incomplete `tool_use` block must not be run either. Any `fallback` block that follows shares the incomplete block's `index`. When `incomplete` is `false`, the block is in `content`.